To check whether a preferred model can power a visually built agent, look for it by family. Opus has seven supported IDs: claude-opus-5-6, claude-opus-5-5, claude-opus-5, claude-opus-4-8, claude-opus-4-7, claude-opus-4-6 and claude-opus-4-5-20251101. Sonnet has claude-sonnet-5-6, claude-sonnet-5-5, claude-sonnet-5 and claude-sonnet-4-6. Haiku has claude-haiku-5-5 and claude-haiku-4-5-20251001. Mythos has claude-mythos-5-2, claude-mythos-5-1, claude-mythos-5 and claude-mythos-preview. Fable has claude-fable-5-2, claude-fable-5-1 and claude-fable-5. These are the models supported by the Claude Console agent builder for Claude Managed Agents, in beta on each one.